**The computer use reference implementation and custom environments**

Anthropic's reference implementation for Claude's computer use tool lives in the `computer-use-demo` folder of the `anthropics/claude-quickstarts` GitHub repository. It is meant for getting started and includes every component needed. You can also build an environment to suit your needs, which requires:

* a virtualized or containerized environment suitable for computer use
* an implementation of the tool's actions
* an agent loop that calls the Claude API and runs the `tool_use` results with your implementations
* an API or UI through which user input starts the loop